A research coordinator at a hospital asks Cowork to look up recent treatment guidelines online and finds that it can't. Down the hall, a developer's Claude Code session looks things up without trouble.

The difference is a default. Their Claude Enterprise organization has the HIPAA configuration applied, the setting that places local Claude Code and Cowork sessions under its Business Associate Agreement (BAA) with Anthropic. Web search is covered under the BAA. It is available in Claude Code, while in Cowork it stays off until an Owner turns on Web search in Organization settings > Capabilities, which is what the coordinator should request.

Pasting a link for Claude to retrieve is a separate feature. Web fetch, where Claude retrieves a URL, is not available with the configuration applied, and no setting enables it.